Rafael runs one C# chatbot in two setups, one calling Claude directly and one going through a cloud provider's client. On SDK version 13.10.0 he compared outgoing requests and found that accented Portuguese letters were readable in the first log but appeared as backslash codes in the second. He suspected a half-finished upgrade.

The difference was expected. Version 13.10.0 (2026-11-17) of the Anthropic C# SDK stopped escaping most non-ASCII text and characters such as `<` and `&` as `\uXXXX`, but a body that the SDK rewrites stayed escaped. That covered requests through `AnthropicVertexClient` and `AnthropicBedrockClient`, and some requests through `AnthropicBedrockMantleClient` and `BetaRefusalFallbackHandler`. The JSON means the same in both forms, so Rafael's logging handler should accept either.

Version 13.19.0 (2026-12-09) later removed the escaping from bodies that `BetaRefusalFallbackHandler` rewrites.